**Decision guide: matching a testing task to the Endform plugin**

The Endform plugin, found in the Claude marketplace at claude.com/marketplace/plugins/endform, gives an agent access to Endform, a service that runs Playwright test suites. The questions below match a team's situation to what the plugin's marketplace listing describes.

**Does the team already have Playwright tests?** Endform works on an existing Playwright suite, and the plugin lets an agent run those tests on Endform.

**Is the suite taking too long?** Endform executes the tests in parallel, which means many run at once. Its marketplace listing puts the gain at "up to 10x faster," a maximum that a given suite may not reach. The agent can also use the plugin to identify individual slow tests.

**Are some tests broken or unreliable?** Besides slow tests, the agent can find failing tests and flaky ones. A flaky test gives inconsistent results, passing on one run and failing on another.

**What should happen to a problem test?** Two actions are available for the failing, flaky, or slow tests that the agent turns up. One is to fix the test. The other is to quarantine it, that is, to set it aside from the rest of the suite.

**Is the goal to check how the application behaves for a user?** For this, the plugin lets the agent verify user flows, the paths a person takes through an application, in a remote browser.

**Is the suite getting larger?** Endform's listing says that the service helps keep a suite healthy as it grows.